**Q: I want to tighten one of the general review rules in REVIEW.md for anthropics/anthropic-cli. I can just edit that line directly in the file, right?**

No, that change belongs in the generator. Most of REVIEW.md in anthropics/anthropic-cli, the repository for the `ant` CLI, is written by a generator. Rules for reviewing the repository's hand-written code go under the heading "This repository's own rules", and an edit anywhere else in the file has to be made in the generator. Both the generated part and the repository's own part give reviewers the same two kinds of list: issues to report as Important, as well as functional bugs, and issues that reviewers should not report.